**Where automatic prompt caching stops paying on the Claude API**

Prompt caching lets a request reuse tokens that were already processed instead of reprocessing them. Automatic caching amortizes the prompt prefix only within one conversation, which matters for an agent that opens a new conversation for every task.

The Claude Cookbook guide "Cost Optimization on the Claude API" (August 9, 2026) measured the effect on an insurance claims-adjudication agent that ran on Sonnet at medium effort with a long manual in its system prompt. With automatic caching alone, each new claim wrote the manual to the cache again on its first turn. One explicit breakpoint on the system block let every later claim read the manual from the cache. In the Anthropic Python SDK, the breakpoint is a `cache_control` entry on the system text block, where `SYSTEM_PROMPT` holds the instructions and manual:

```python
system = [
    {
        "type": "text",
        "text": SYSTEM_PROMPT,
        "cache_control": {"type": "ephemeral"},
    }
]
```

Cost per task fell from about $0.050 to about $0.022, and the pass rate on the 10-claim eval stayed at 10/10. No other lever added to that interactive loop moved the cost-quality frontier at the quality bar.

A competing idea was tool wrapping: take the manual out of the system prompt and serve it through a `read_manual` tool. It cost about the same, roughly $0.021 per task, but scored 9/10. A model reading through a tool sees only the sections that it thinks to fetch, so on borderline cases it can decide from a partial reading or run out of turns while paging through the manual.

Each lever ran twice against the eval. The guide stresses multiple trials because a lever that seems promising in theory can have negative downstream effects in practice.